A support organization spread across four continents writes every schedule in UTC. Its administrator would like the desktop assistant not to be handed each agent's local time zone along with their questions.

Claude Desktop v20.10192.0 (2026-12-29) added `locationMetadataEnabled` for third-party (3P) deployments. If it was `false`, Claude wasn't told a user's time zone. The administrator sets it to `false` to apply that choice through the deployment's settings. Otherwise, the decision fell to each user, who could turn it off in Settings > Privacy. There was one exception to plan around: in sessions on the user's computer, Claude could still read the computer's clock. The setting therefore stops the time zone from being passed along, but it doesn't hide local time in those sessions.